**To keep a conversation going in Rust, I assume I need to pull the text out of Claude's reply and convert it into a message parameter first. Right?**

No conversion is needed. In the Anthropic Rust SDK (in beta), already-built `MessageCreateParams` have an `add_message()` method, and it accepts Claude's reply exactly as `create()` returned it. The same method also takes your next turn, built with `MessageParam::user(...)`. Chain the two calls, reply first, bind the result, and send the extended parameters:

```rust
let reply = client.messages().create(&params).await?;
let params = params
    .add_message(reply)
    .add_message(MessageParam::user("Tell me more."));
let reply = client.messages().create(&params).await?;
```

The first call passes `&params`, which leaves the parameters available to extend for the second turn.